Suppose an assistant message in a Claude Enterprise chat lists `requirements_tracker.xlsx` under `generated_files`, and you want it on disk. A curl request to the Compliance API does this with a Compliance Access Key and the version header:

```bash
curl --fail-with-body -sS \
  "https://api.anthropic.com/v1/compliance/apps/chats/generated-files/claude_file_01Qm7RzKdTgWnYbVx3HcLpE5/content" \
  -H "x-api-key: $ANTHROPIC_COMPLIANCE_ACCESS_KEY" \
  -H "anthropic-version: 2026-10-21" \
  --output "requirements_tracker.xlsx"
```

The path segment is `generated-files` because of the array that the ID came from. An ID from the `files` array would instead go to `/v1/compliance/apps/chats/files/{file_id}/content`.